A developer checking which Claude Platform features qualify for zero data retention (ZDR) can count the one that displays a summary of Claude's thinking while a response streams. Covered Models are subject to restrictions, so the eligibility is not unconditional. Subject to that limit, the ZDR status of streaming thinking summaries is eligible.